The report template for a library's book-recommendation bot on the Claude API has two columns, "fastest at today's cost" and "fastest within our cost limit". The developer sees the same setup in both and suspects a bug.

Nothing is broken. A measured latency search takes the fastest eligible configuration (model, effort and thinking settings with their changes) twice: once among those costing no more per task than the baseline, which is the current setup, and once among all eligible ones. One configuration can win both, and it always does when the cost limit is no higher than today's cost. The library capped spending at today's level, so the match is expected and the report should say so.

Each result also lists its tied set of configurations. If the library gave a latency target, the report states whether each result meets it.